**Briefing: From Meeting Request to Cleanup in Zoom's Meeting SDK on Android**

**Context.** Anthropic's knowledge-work-plugins repository includes a partner-built Zoom plugin for Claude. Its Android lifecycle workflow for the Meeting SDK has six steps in this order:

1. Boot the app and precheck permissions.
2. Initialize the SDK.
3. Authenticate for SDK access.
4. Request to join or start the meeting.
5. Handle in-meeting events.
6. Leave or end the meeting, then release and clean up.

This briefing concentrates on the second half of that list.

**The request.** Step four is the join/start request. Among the failures that the plugin's guide catalogs is the join/start parameter mismatch, which involves the meeting number, the passcode or the meeting type.

**Inside the meeting.** Step five has the app handle events for audio, video, chat, share, BO and recording. The guide attaches a condition to this list: it applies where those features are enabled.

**Device and media.** A separate kind of failure is the device/media state mismatch. According to the guide, it involves permissions, the audio route or camera availability. Permissions thus appear twice in the workflow, once as the precheck in step one and once as a possible point of mismatch.

**The exit.** Event handling is followed by step six. That step has two parts, leaving or ending the meeting and performing release/cleanup, so the sequence is not complete at the moment the meeting is left or ended.